`max_tokens=16000` for the summary and `max_tokens=8192` for ordinary turns: these limits are one of the few settings that separate the two request types in Anthropic's Python example for summarizing a running conversation. Another is `compaction={"type": "summarize"}`, present on the summary request and absent from normal turns. The model `claude-opus-5-6`, the `system` prompt and `betas=["compact-2026-09-04"]` are identical on both, so regular turns send the beta too. The example demonstrates background compaction, a Claude API beta in which the compaction request runs while the conversation continues.